**I assumed that an expired task takes its artifacts and slide decks with it, like a chat does. Is that correct?**

No, tasks leave more behind. When automatic deletion in Claude Desktop on third-party (3P) removes an idle task, it deletes the task, the task's copies of attached files, and its outputs. The task's live artifacts, which are interactive pages, stay.

A conversation started from the home screen that is a task, as can happen with Unified Claude on, is deleted the same way, and its live artifacts also stay.

Designs and slide decks are kept as well. Those made in a task, in a home-screen conversation that is a task, or in a Code session remain on the device until the user deletes them.